# Handover conversation: taking ownership of Anthropic cloud links

Two platform engineers go over linked cloud accounts, the cloud accounts that an organization has proved it administers so that its approved Anthropic programs can apply to Claude usage there.

**New owner:** Do I create one link for each Claude platform?

**Outgoing owner:** You link accounts, and each link covers the platforms in it. An AWS account brings two platforms, a Google Cloud project brings two, and an Azure subscription brings one. That is five across the three clouds.

**New owner:** Why two for Google Cloud?

**Outgoing owner:** Claude Models on Google Cloud has an Anthropic managed variant and a Google managed variant. The project link takes in both.

**New owner:** And Claude Platform on AWS? Is that a special link type?

**Outgoing owner:** No. It falls under the AWS account link, just as Amazon Bedrock does. Timing matters, though. If Claude Platform on AWS is set up after the account was linked, you refresh the link. That verifies the account again and links the account's new Claude Platform organization to ours. The same goes for Claude Models on Google Cloud (Anthropic managed).

**New owner:** Can I reverse a refresh?

**Outgoing owner:** Not yourself, so check for reasons to wait before clicking **Refresh** in the Verification Portal. Only AWS accounts and Google Cloud projects linked with the standard steps have that button.

**New owner:** What are the standard steps?

**Outgoing owner:** There are three stages. Identify the account, grant verification access, then verify. Only someone who administers the account can run the setup in the cloud. Granting access gives Anthropic read access that differs by cloud, and you can remove it later.